**Support reply: "My budget change keeps getting rejected"**

Thank you for the details on your Claude Managed Agents session. You reported that it is `idle` with `stop_reason: budget_reached`, that the new cap you sent is well above the consumed cost, and that the change is still refused. You also noted that the session's usage now includes a model with no list price. That last point explains the rejection.

A session budget is a hard ceiling measured in list cost, which is the session's consumption priced at public list rates. Models without a list price cannot be budgeted. The rule applies at two moments:

- *At creation.* A budgeted create returns a 400 when the agent, any agent on its multiagent roster, or the advisor uses an unpriced model.
- *While running.* Once a budgeted session's usage comes to include an unpriced model, changes to the budget are rejected. This is your case.

A session budget normally allows two updates, changing the cap or removing it. With the first one closed, the way to resume is removal: update the session with `budget: null`. The paused work then continues automatically. Sending events will not restart it.

Please weigh one consequence first. Removal cannot be undone, so this session can never be given a budget again and will run uncapped from that point. In the ordinary case, where every model is priced, changing the cap is the right choice for a session that should stay limited.

Your work is safe while you decide. Reaching a budget pauses a session without terminating it, and the conversation history and the sandbox are both preserved.